**Minimum versions 79, 92 and 15.2**

Three version numbers cover the browser table in the Zoom plugin's guide for the Zoom Meeting SDK Web. Version 79+ applies to Firefox, 15.2+ applies to Safari and iOS Safari alike, and 92+ is shared by Chrome, Edge and Android Chrome. Every row carries the note "Full support with COOP/COEP", which refers to the Cross-Origin-Opener-Policy and Cross-Origin-Embedder-Policy headers. The feature whose support these numbers describe is SharedArrayBuffer.